**Q: We use a tool that report-builder doesn't mention anywhere. Are we stuck, or would Claude write something against the vendor's API?**

Neither. The report-builder skill in Anthropic's Small Business plugin describes its named connectors as "the tested paths, not a wall." If the owner wants to use a tool that isn't connected or listed, the skill tells Claude to offer `build-connector`. It checks the connector directory first and otherwise connects through Zapier. It never hand-builds against a raw API.

Once the connection exists, the tool joins report-builder like any other optional connector and falls under the same approval gates.